An agency that builds booking tools for climbing gyms keeps a separate Claude Console workspace for each client. One gym's route-setting tools run on a closed network, and the developer needs to know where to register a link to them and which workspace it will land in.

That link is an MCP tunnel, a Claude Platform feature in research preview (access by request) that lets Claude call a private MCP server. Tunnels are created in the Claude Console on the MCP tunnels page:

```
platform.claude.com/workspaces/default/resources/mcp-tunnels
```

Each tunnel belongs to one workspace, so the order of clicks matters to the agency. The developer first selects the gym's workspace in the workspace picker in the sidebar, then clicks **New tunnel** and gives the tunnel a name. Doing so takes a Console role that can manage MCP tunnels.